**My agent sets a small `max_tokens`, and some tool-use responses from Claude come back chopped off. Should I try to repair them?**

Send the request again with more room. `max_tokens` is the limit on how long a Claude Messages API response can be, and a response that reaches it gets cut off with a stop reason of `max_tokens`. When that happens during tool use, the remedy is a retry of the request with a larger `max_tokens` value than the one that proved too low.

Check `stop_reason` on each response so your loop can spot the case. A value of `tool_use` means there are tool calls to run, while `max_tokens` means the output hit the limit and the request needs repeating with a higher number.